A plant controller argues that a shaky data link is still better than nothing, because at least some numbers come through most days.

The custom-connector skill in Anthropic's Claude for Manufacturing plugin takes the opposite position when the failure is a quiet one: "A connector that fails silently is worse than no connector." The difference lies in what people can see. With no connector, there is an obvious gap. A connector that fails silently produces confident, wrong output that looks exactly like a working connection. The controller could read such output without any signal that it had gone bad. For this reason the skill has Claude say how a connector will break while the customer is still listening.